Before opening a pull request, a developer who wants every review dimension checked can use the prompt "Review my code before I create this PR", which starts a comprehensive quality check. This works because the wording of a request determines which agents activate in the PR Review Toolkit, a plugin on the claude.com marketplace.